**What does my MCP server need to have in place before I start on Enterprise Managed Auth?**

Two things are required of the MCP server itself. It must implement MCP authorization, including Protected Resource Metadata discovery, and it must meet Claude's authentication requirements for connectors. The MCP authorization specification is at `https://modelcontextprotocol.io/specification/draft/basic/authorization`.

Enterprise Managed Auth, which lets organizations on Claude Team and Enterprise plans connect their users without individual OAuth consent screens, doesn't apply to authless servers. A separate prerequisite falls on your authorization server: it has to register Claude through a Client ID Metadata Document or through a client that Anthropic set up for your server's URL, because Dynamic Client Registration isn't supported.